Once a search has surfaced a promising doctor, the next steps are often to read more about them, see where they practice, and get in touch. Opening the provider's profile, viewing locations on a map, and calling the practice directly are the actions available for this in Vital Care Finder, the Claude marketplace plugin for finding primary and specialist care in the United States.